Evaluate is the first phase of Anthropic's rollout framework for Claude Cowork, and it occupies Month 1. Four actions belong to it: a security review, identifying 2-3 champion teams (the early-adopter teams that lead the pilot), installing pre-built plugins, and connecting 1-2 core systems. Anthropic's guide "Deploying Claude across your organization" says an organization should expect to see champions reporting back use cases, along with the first "this saved me an hour" moments.